# Decision guide: which optional hillclimb fields to populate

A hillclimb eval report is rendered from `state.json`, whose optional fields each serve a distinct reader need. Match the need to the field.

**Readers must know which data the report came from.** Add `source`, which is displayed as a grey header bar:

```ts
source?: {
  path:         string,   // data dir, relative
  n_files:      number,
  content_sha:  string,   // sha256 of sorted (relpath, file-sha) pairs
  generated_at: string,   // ISO 8601
}
```

**Readers care about particular runtime measurements.** Supply `perf_fields`, a `PerfField[]` naming the runtime fields to surface. Without it, the renderer falls back to its default set.

**Readers need the grading criteria in words.** Write the rubric as markdown in `metrics_md`.

**Readers want the story of the run.** Use `summary.narrative`, the model-written executive summary in markdown. It is redone each round and ends as a 4-part summary. Pair it with `summary.best_variant`, which names the best variant by id.

**Readers want scores per split.** Provide any of `summary.train`, `summary.val` and `summary.test`, each a `SplitScore`. The test score serves as the headline and carries confidence interval bars. Set `summary.headline_metric` to the id of the metric behind those scores, because the score-by-split chart takes its title from it.